While reviewing a colleague's code for Zoom calls inside an Electron desktop app for sales coaching, Tomás notices that the hang-up handler exits the meeting and does nothing else. He wants to know whether leaving is really the end of the job.

It is only half of the final step, going by the Zoom plugin, a partner-built Claude plugin in the anthropics/knowledge-work-plugins repository. Its Electron Meeting Embed use case describes a five-step typical flow for embedding Zoom meetings in an Electron application, and the fifth step reads: "App leaves and performs explicit SDK cleanup." The SDK in question is Zoom's Meeting SDK, which the Electron app initialized and authenticated earlier in the flow.

Tomás should ask for the handler to do both things: leave the meeting, and explicitly clean up the SDK.